The 30-day data retention requirement on the Claude API applies to Claude Opus 5.6 and Claude Fable 5.2. Claude Sonnet 5.6, Claude Haiku 5.5, Claude Opus 5.5, Claude Sonnet 5.5 and Claude Haiku 4.5 don't carry it. Some organizations qualify to use Opus 5.6 and Fable 5.2 with zero data retention (ZDR) instead. Developers with a ZDR arrangement, and those on a cloud platform, should check the model-specific data retention requirements first. The Claude API answers a configuration that doesn't meet them with a 400 error.